Legal Brain Agent, the legal-specialized AI agent developed by Bengo4.com and listed on the Claude marketplace, includes citations in all of its outputs, according to its listing. The listing also says those outputs are grounded in highly reliable sources. In its English wording, the result is "substantiated answers that are practical for real-world legal work." These statements about citations and reliability are the listing's own claims.